**`betafallback.BetaRefusalFallbackMiddleware()` in the Go Claude SDK**

`betafallback.BetaRefusalFallbackMiddleware()` gives Go programs client-side refusal fallback (beta), meaning that refused requests are retried on fallback models. Create the state and pass it with `betafallback.WithBetaFallbackState`:

```go
state := &betafallback.BetaFallbackState{}
opt := betafallback.WithBetaFallbackState(state)
```

An error from a non-streaming retry is raised. One case gets an extra attempt beforehand: a retry that had a credit token and drew a 400 error is sent once more without the token.